Phase 2 of `/plugin-dev:create-plugin`, titled Component Planning, determines which components a new Claude Code plugin needs. Before the phase, Claude must load the plugin-structure skill with the Skill tool in order to understand component types. It then works out how many of each type are needed, what each one does, and rough triggering or usage patterns. The plan goes to the user as a table like this example from the command, and the user confirms or adjusts it:

```
| Component Type | Count | Purpose |
|---|---|---|
| Skills | 5 | Hook patterns, MCP usage, deploy, configure, validate |
| Agents | 1 | Autonomous validation |
| Hooks | 0 | Not needed |
| MCP | 1 | Database integration |
```